**Q: New to marketing analytics here. People keep saying "attribution." What does it mean, and which kinds does Anthropic's marketing plugin cover?**

The plugin's performance-report skill defines attribution as determining which marketing touchpoints get credit for a conversion. It matters because buyers typically interact with several channels before they convert, so the credit has to be assigned among them. The skill covers six common attribution models: last touch, first touch, linear, time decay, position-based (also called U-shaped) and data-driven. For each one it explains how the model works, what it is best for and its limitation.